Kenji mentors new hires in a telecom company's legal team, and one of them asks what method an AI assistant follows when it works through an agreement. Kenji wants an answer he can compare with how he trains people.

The review-contract skill in the Legal Productivity Plugin, kept in Anthropic's GitHub repository anthropics/knowledge-work-plugins, lays out five steps for its clause-by-clause analysis. Claude first identifies the contract type. It then determines the user's side, such as vendor or customer. Third, it reads the entire contract before flagging any issues. Fourth, it analyzes each material clause against the position in the playbook, the organization's record of its preferred terms. Finally, it considers the contract holistically, asking whether the overall risk allocation and commercial terms are balanced.